**Q: I assumed an old MCP server would reject anything sent before `initialize`. If my modern-only stdio client skips discovery, won't it simply get an error?**

Not reliably. Some legacy MCP servers do not validate that a request arrives after the `initialize` handshake. If your client goes straight to an era-ambiguous method, meaning one such as `tools/call` that could belong to either a modern or a legacy version, such a server would process it under legacy semantics. For this reason, the stdio transport in specification 2026-07-28 RECOMMENDS that modern-only clients probe with `server/discover`, even though they aren't required to. The probe produces a deterministic failure against a legacy server.